# Troubleshooting: Claude still opens automatically after setting `auto_open.default_on`

**Applies to:** Claude for Excel, PowerPoint, and Word deployed through a third-party platform.

**Symptom.** You added `auto_open.default_on` to the manifest's `disabled_features` key, but Claude still reopens with some files.

**What the slug does.** It changes a default and takes no feature away. With the slug set, opening Claude in a file no longer marks that file to reopen Claude. The mark is the `Office.AutoShowTaskpaneWithDocument` setting.

**Cause 1: the file was marked earlier.** The slug does not clear existing marks. Someone has to open the file, turn off **In this file** under **Auto-open Claude** in the add-in's settings, and save the file.

**Cause 2: the user chose auto-open.** Under **Auto-open Claude**, users can re-enable the behavior for their own files with **In files where you've opened Claude**, or for a single file with **In this file**. If a user had already made a choice with **In files where you've opened Claude**, it remains in force on that device.

**Cause 3: another list replaced the manifest's.** A `disabled_features` list from a bootstrap endpoint, or from your own Entra claims, replaces the manifest's list. Add the slug to each place that returns the key.

**Cause 4: the Enterprise Admin Console took over.** The console has no setting for this slug. As soon as you turn off any other feature there, the console's list of turned-off features replaces the manifest's `disabled_features` for members who sign in to your organization. Those members are then no longer covered by `auto_open.default_on`.